**Q: If someone writes "delete my account and send me my data first", my reading is that they've made two requests. Does the privacy-legal DSAR skill see it that way too?**

It does. The dsar-response skill, part of the Privacy Counsel Plugin in Anthropic's anthropics/claude-for-legal repository, uses that exact sentence as its example of a combined data subject request. It classifies the message as deletion plus portability. Deletion (erasure) means removing the person's data, subject to exemptions, and portability means giving them their data in machine-readable format.

The skill's instruction for combinations is to handle them as two linked requests. This comes up at the classification step, where Claude is told to identify which right or rights the data subject is invoking.